A social media manager for a sportswear label keeps approving posts she knows are mediocre, because checking them against the style PDF uses up her day. She wants to explain to her boss why the document and the schedule are both failing.

The two co-founders of brand.ai, a company that builds brand management software on Claude, gave their diagnosis in Anthropic's case study. Michael Carter argued that the document itself is too small for the job: "Today's brands exist as a massive mosaic of digital touch points, different narratives, and experiences that can't be contained in a static guideline document." Chelsey Susin Kantor described the effect on people. Teams end up with a culture of "it's good enough," she said, because they lack time to do better, and they are "trapped in a cycle of managing brand compliance instead of growing their brands."